**`typescript-lsp`**

`typescript-lsp` is the Claude Code code intelligence plugin for TypeScript and JavaScript. It connects Claude Code to a language server so that Claude gets diagnostics and code navigation in terminal sessions. The plugin depends on the `typescript-language-server` binary, which you install with npm before installing the plugin:

```
npm install -g typescript-language-server typescript
```